**Q: Our dashboard already pulls engagement numbers from the Claude Enterprise Analytics API. To add token usage from the Usage and Cost Analytics API, must we request another scope?**

No. Both APIs are read with the same Enterprise Admin API key scope, `read:analytics`. Through the Claude Enterprise Analytics API, it reads engagement, adoption, cost, and usage reports. Through the Usage and Cost Analytics API, it reads token usage and cost reports.

A further scope becomes necessary only when the dashboard reaches into a different API. Showing each member's spend limit, for instance, takes `read:spend_limits` from the Spend Limits API, and one key can hold that scope together with `read:analytics`.